A ticketing platform lost a certificate authority (CA) for its Claude Enterprise MCP tunnel and has no record of the fingerprint. A proxy is still running and might be serving a certificate from that CA. The Owner reviewing **Certificates** wants to revoke whatever isn't on the engineer's list.

Here the tunnel check tells the Owner to hold off. All three conditions for an unrecorded CA are met: a qualifying case applies (the lost CA), a running proxy might still serve it, and its fingerprint wasn't recorded. The Owner therefore revokes no certificate on this tunnel and contacts the company's Anthropic account team. Revoking a CA that an install still uses would make its requests fail immediately.

The Owner still checks each token on the tunnel. The unrecorded CA explains only one certificate, so any further unknown certificate, or any unknown token, leads to the response for a compromised MCP tunnel.